**Q: Hi all, my background job finished, I sent its result on my message thread, and I got a 404 `thread_not_found`. Have I lost the result, or is there a way to get it to Claude?**

You can still deliver it. A message thread (Messages API, beta) is best-effort, so you keep your own copy of the conversation. Send that full copy, plus the async tool result, as a new create request. In the Python SDK:

```python
client.beta.messages.create(
    model="claude-opus-5-6", max_tokens=16000,
    system=SYSTEM, tools=TOOLS,
    messages=history + new_messages,  # new_messages holds the result
    thread={"type": "create"},
    betas=["message-threads-2026-08-12"],
)
```

`SYSTEM`, `TOOLS`, `history` and `new_messages` are your own values. A create request accepts every result that a request without `thread` would accept. The replacement thread can expire like the first one, so keep the 404 handling for later turns.